`field_sources` is the object in the claude-for-manufacturing plugin's intake form that maps a field name to its `source_ref`, recording which file and which page the value came from. It appears at two levels. The inquiry-level object covers every header field and every commercial-term field. Each line item also carries its own `field_sources`, scoped to that line only. Commercial terms are never nested inside a line item's object. The record lets an estimator verify a value without re-reading the whole RFQ (request for quote) package.